# How Authentication Shapes Server Names in the Official MCP Registry

Nobody publishes a Model Context Protocol (MCP) server to the official MCP Registry without authenticating first. The registry is in preview, so breaking changes or data resets may occur before general availability. The authentication method also decides the namespace, the part of the server's name before the slash, that the name in `server.json` must use.

| Method | Required name form | Example |
| - | - | - |
| GitHub-based | `io.github.username/*` or `io.github.orgname/*` | `io.github.alice/weather-server` |
| Domain-based | `com.example.*/*` | `io.modelcontextprotocol/everything` |

**GitHub-based names.** A publisher who authenticates through GitHub always receives the personal namespace `io.github.<your-username>/*`. An organization namespace, `io.github.<orgname>/*`, has a stricter rule: the publisher must be an Owner of that organization. Ordinary membership is no longer sufficient. The registry checks the membership role so that someone who merely belongs to an organization cannot publish or overwrite servers under its name.

**Domain-based names.** Here `com.example` stands for the publisher's domain written in reverse-DNS form, with its labels in the opposite order. The domain `modelcontextprotocol.io` becomes `io.modelcontextprotocol`, as in the example above.

One domain-based method is DNS authentication, which relies on a TXT record generated from a public/private key pair:

```text
example.com. IN TXT "v=MCPv1; k=ed25519; p=${PUBLIC_KEY}"
```

An ECDSA P-384 key uses `k=ecdsap384` in place of `k=ed25519`. The record belongs on the apex of the domain (`example.com` itself), following SPF-style placement. A record placed DKIM-style under a selector such as `_mcp-auth.example.com` is invisible to the registry, and authentication then fails with a generic signature error.